**Q: We're on GKE with the Agent Sandbox add-on, and it serves SandboxClaims, so the claim mode in cma-dispatcher should just work, right?**

It won't. The GKE add-on does serve SandboxClaims, but its admission policy bans every kubelet-issued credential in a sandbox pod, and the claim path relies on a projected service-account token. For Claude Managed Agents on such a cluster, run `cma-dispatcher` on the direct path:

```sh
CMA_DISPATCHER_CLAIM_MODE=direct
```

The flag form is `-claim-mode direct`. The dispatcher then creates the Sandbox itself, with no claim. It writes a fresh per-sandbox nonce into a Secret that only the pod's fetch container reads, through an env valueFrom. The pod presents that nonce, and the dispatcher accepts it only from the address of that sandbox's own Running pod.